**The CA we gave our MCP tunnel still has about two months left. That's plenty of time, surely?**

It's already inside the cutoff. For a Claude Enterprise MCP tunnel where you supplied a certificate authority (CA) and its key, the setup component issues every server certificate for 90 days and refuses a CA that expires sooner than that. The replacement should be finished more than 90 days before the CA's expiry date, so start now.

Use the "Replace your own CA" procedure, after confirming that it fits: your Helm values set `caSecret`, or your Docker Compose `setup` service uses `--ca-dir`. It applies only to deployments that supplied both a CA and its key, because its steps place the CA key in the deployment.